**Checklist: will this action erase my widget's entries?**

Use this before changing anything around a custom Home Screen widget made by Claude in Claude for iOS (beta; Pro, Max, and Ultra plans). "Entries" means the counts, streaks, lists, and similar values you put into the widget, which are saved on your device.

| Planned action | Effect on entries |
|---|---|
| Ask Claude to add a site or more access | Erased |
| Ask Claude to remove a connected app, your location, Claude, or content from a scheduled task or a chat | Erased |
| Disconnect or turn off an app the widget uses | Erased |
| Take back the widget's access to an app | Erased |
| Disconnect or turn off an app the widget's scheduled task uses | Erased if Claude listed that app in the widget |
| Switch account or organization, when the widget uses a connected app or location or gets content from a scheduled task or a chat | Erased |
| Switch account or organization, for any other widget | Kept until you switch back |

Take a habit tracker that uses no connected app, location, task, or chat content. Its streak survives a switch to another organization and back. If you later ask Claude to have it pull from a website, the streak is wiped, because that change adds a site.

Getting a widget back doesn't restore its entries. Once you sign in again, reinstall the Claude app, or set up a new device, your widgets return when you open the app, without what you had entered. You may also need to place them on the Home Screen again and tap "Allow" once more.